**Code review flagged my `extra_body` line as a security issue. Why?**

*I hard-code `model` and `max_tokens` in the call, then merge a webhook's payload into `extra_body`. The important values are fixed, so what can go wrong?*

They aren't actually fixed. In the Anthropic Ruby SDK, a value in `extra_query`, `extra_body` or `extra_headers` overrides the documented parameter that has the same name. These three options live under `request_options:` and exist for sending undocumented parameters.

If the webhook payload contains a `max_tokens` or `model` key, that value replaces the one that you wrote in the `messages.create` call, and whoever controls the payload controls those settings. For security reasons, use all three options only with trusted input data. An outside payload doesn't qualify, so build the hash from values that your own code decides.